Yuki's script summarizes Claude settings changes for her platform team, treating every value as true or false. One day it crashes on an entry whose value is text.

The entry came from the Compliance API feed, `GET /v1/compliance/activities`, inside a `ClaudeOrganizationSettingsUpdated` activity. Its type is `claude_data_certified_queries_plugin_id`. It records that the plugin holding the organization's Claude Data certified queries, the queries members mark as trusted for Claude to reuse, was chosen, changed or cleared.

Its values are strings rather than booleans. `current_value` is the tagged ID of the plugin chosen immediately after the change, and `previous_value` is the tagged ID chosen immediately before. A null `current_value` means the choice was cleared. A null `previous_value` is ambiguous: either no plugin had been chosen, or its ID had not been recorded. Yuki's script should not label such an entry a first-time choice.